**Is the transit API rejecting us, or is something else?**

A commuter app has an agent run a script that downloads bus timetables over HTTPS. The script keeps receiving a 403, and the developer has already rotated the transit agency's API key twice with no change.

The response body deserves a look before any more keys are replaced. In a Claude Managed Agents (beta) cloud sandbox, a request on port 80 or 443 that is refused because its host is not allowed gets a 403 that names the blocked host. With `limited` networking, the remedy is to include that host in `allowed_hosts` in the environment, the configuration that defines the sandbox. In Python:

```python
environment = client.beta.environments.create(
    name="bus-timetables",
    config={
        "type": "cloud",
        "networking": {
            "type": "limited",
            "allowed_hosts": ["transit.example.com"],
        },
    },
)
```

Entries are bare hostnames or wildcard patterns, with no URL scheme, port or path.